Claude Opus 5, called through the Anthropic C# SDK, thinks unless told otherwise and uses `high` as its default for `OutputConfig.Effort`, the setting for thinking depth. Turning thinking off is allowed under one condition: `ThinkingConfigDisabled` must be paired with an effort of `high` or lower. Combining it with `xhigh` or `max` makes the Claude API return a 400. Because the default effort is `high`, a request that disables thinking and leaves effort unset stays inside the permitted range.